# Worked Example: Virtual Speaker and Microphone in the Zoom Video SDK for Windows

Suppose an application needs to inspect incoming audio and also supply audio of its own. The Zoom Video SDK for Windows, as documented in the partner-built Zoom plugin in anthropics/knowledge-work-plugins, provides a virtual speaker for the first job and a virtual microphone for the second.

**Receiving.** `IZoomVideoSDKVirtualAudioSpeaker` has separate callbacks for mixed, one-way and shared audio. Each passes an `AudioRawData*`, and the one-way callback adds an `IZoomVideoSDKUser*`.

```cpp
class MySpeaker : public IZoomVideoSDKVirtualAudioSpeaker {
public:
    void onVirtualSpeakerMixedAudioReceived(AudioRawData* data_) override {
        char* pcm = data_->GetBuffer();
        unsigned int bytes = data_->GetBufferLen();
        unsigned int rate = data_->GetSampleRate();
        unsigned int channels = data_->GetChannelNum();
        unsigned long long ts = data_->GetTimeStamp();
    }
    void onVirtualSpeakerOneWayAudioReceived(AudioRawData* data_,
                                             IZoomVideoSDKUser* pUser) override {}
    void onVirtualSpeakerSharedAudioReceived(AudioRawData* data_) override {}
};
```

Here `pcm` points to 16-bit PCM data, `bytes` is its length in bytes, `rate` is in Hz, and `channels` is 1 for mono or 2 for stereo.

**Sending.** `IZoomVideoSDKVirtualAudioMic` hands over an `IZoomVideoSDKAudioSender*` in `onMicInitialize`. Its remaining callbacks, `onMicStartSend()`, `onMicStopSend()` and `onMicUninitialized()`, take no arguments. The sender exposes one method:

```cpp
virtual ZoomVideoSDKErrors Send(char* data,
                               unsigned int dataLength,
                               int sampleRate) = 0;
```

`Send` takes a sample rate but has no channel-count parameter, unlike the incoming object, which reports both.

**Errors.** The `ZoomVideoSDKErrors` enum holds two audio entries: `ZoomVideoSDKErrors_Session_Audio_Error` is 4001 and `ZoomVideoSDKErrors_Session_Audio_No_Microphone` is 4002. The neighboring video entries are `ZoomVideoSDKErrors_Session_Video_Error` (5001) and `ZoomVideoSDKErrors_Session_Video_Device_Error` (5002).